**Say what "done" means, and ask for cross-checks**

A prompt like "look into battery suppliers" leaves Claude guessing about what would count as a good answer. Spelling out the target, for example a shortlist with the reasons for each pick, defines success. Asking Claude to confirm what it finds in more than one source covers verification. Claude's latest models (the current lineup includes Claude 4.6 and later models and Claude Haiku 4.5) are already effective at finding and combining material from many places. Anthropic's names for these two techniques are clear success criteria and source verification.